At a game studio, a build engineer wants an agent to work on a large repository whose builds need a big machine and a specific set of preinstalled tools. She asks who would pick the hardware and the image, and whether the studio's usual logging would see the agent's activity.

With self-hosted sandboxes for Claude Managed Agents, announced by Anthropic in public beta at Code w/ Claude London 2026, tool execution happens in an environment the customer configures. The customer controls compute sizing and the runtime image for compute-heavy work, so she chooses both. Anthropic also said that the customer's network policies, audit logging and security tooling apply to that environment, and that files and repositories don't leave the customer's perimeter.